A question and the document it refers to can reach an AI model together, in one prompt, with no extra tool calls to fetch the document. The CLI application in the Claude Academy course "Introduction to Model Context Protocol" works this way: it inserts the content of a Model Context Protocol (MCP) resource into the prompt and sends everything to the model. The step that sets this off is the user selecting a resource with "@".